A tutorial-built login for an online stationery shop sends the fixed word "login" as its one-time value on every request and never looks at it again. The new maintainer wonders whether to delete the line or repair it.

In signing in with Claude, a Beta Service, the parameter is `nonce`, and it is recommended, not required. Repairing it means three things. The shop generates a random value for the request instead of a constant. It keeps the value to 512 characters or fewer. And it compares the value with the one that `auth.claude.com` returns in the ID token, the token that identifies the person and arrives when `scope` includes `openid`.

The comparison is not optional once the parameter is used: an app that sends a `nonce` must check it.